To find out where authorization is defined for a non-human identity like `ci-deploy-bot` in the Claude API, look at the federation rules that reference it, because those rules are what carry authorization. The referenced thing is only a name together with an organization, a pure identity. That identity is a service account, represented by the `ServiceAccount` object and identified by an ID starting with `svac_`.